A requirements checklist might ask for image input alongside text, text replies of up to 128K tokens on the synchronous Messages API, room for 1M tokens of context, and knowledge that is dependable through June 2026. One model that meets each item, and whose training data also ends in June 2026, is Claude Mythos 5.1 (`claude-mythos-5-1`). It returns text only, and an organization has to be verified by Anthropic to use it.